**Is it fine to sync new settings back into the running release's files?**

*I like both release directories to match. While doing the extra upgrade work for our particular self-hosted Claude Managed Agents setup, can I edit the old and new files together?*

By default, no. The extra upgrade work for particular Kubernetes, Docker Compose, database, sign-in and network setups follows two rules. Setting changes go only in the new release's files, and the work happens while the old release is still running.

An individual case can override either rule, so read the instructions for each case that applies to you. PgBouncer in transaction mode is one such exception: if you switch to a direct database connection, you change both releases' files so that a rollback also connects directly. Without an explicit instruction like that, leave the old files alone.